Cutting data in the onboarding interview of Anthropic's Claude for Manufacturing plugin is recorded per material and tool class as surface speed (SFM) and chip load (inch per tooth). A plant that keeps it in an Autodesk Fusion tool library can give the library's name instead. If the plant has none, hours worked out from a drawing are labelled as library defaults. An estimator's ballpark figure is stored as `assumed`, never as plant data.